A default of 2048 dimensions marks out one model among Voyage AI by MongoDB's latest-generation text embedding models, the rest of which default to 1024. It also supports 256, 512, and 1024 dimensions and accepts a 32,000-token context. This is the open-weight member of the family, licensed under Apache 2.0 and downloaded from Hugging Face for you to run on your own. Do not expect to call it through the Atlas Embedding and Reranking API, where it is not available. Its name is `voyage-4-nano`.